A Model Context Protocol (MCP) server on specification 2026-07-28 cannot always finish a request straight away. If it needs more information to process the request, it returns a result containing an `InputRequiredResult` object and labels it `"input_required"`. If the request has succeeded, it returns the final content and labels it `"complete"`. Because the structures can differ, the client reads the label to decide how to parse the `result` object. That label is the `resultType` string:

```json
{ "jsonrpc": "2.0", "id": 1, "result": { "resultType": "complete" } }
```